**Q: I thought I had to commit to a single Claude model for my whole backend. Can one endpoint mix them?**

It can, and in production it should. The Claude API takes a `model` parameter on each call, so you can route different kinds of work to different models inside the same endpoint instead of using one model for everything.

Take an operations dashboard with a document processing route:

- Claude Haiku 4.5 (`claude-haiku-4-5`) classifies every incoming file.
- Claude Sonnet 5 (`claude-sonnet-5`) drafts client updates.
- Claude Opus 5 (`claude-opus-5`) handles only RFP (request for proposal) responses.

That's a single queue with three models, picked per task. The high-volume step runs on the fastest, lowest-cost tier, and the slowest, costliest of the three is called only for RFP responses.